# Worked example: reviewing code before it is open-sourced

A team plans to release one of its own projects as open source, and its counsel runs the `oss-review` skill from the `ip-legal` plugin in Anthropic's claude-for-legal repository.

**Scope.** The skill recognizes three scopes: a dependency list such as package.json, go.mod, Cargo.toml or an SBOM (software bill of materials); a single library; and outbound code, meaning code the team is preparing to open-source. Claude is told to infer the scope from the file when given a path and to ask when not. Counsel passed no path, so Claude asks, and counsel picks outbound code.

**Reading licenses.** For each embedded package, the instruction is to read the actual license text and not rely on metadata alone. The skill's reason is that LICENSE files can be wrong and package metadata can be stale.

**Compatibility.** Because the scope is outbound code, an extra check applies: the license the team has chosen for its release must be tested for compatibility against every embedded dependency.

**A contested point.** Suppose one dependency is under the LGPL and the analysis turns on linking scope. The skill lists LGPL linking scope, AGPL's "interacts over a network," and GPL-3.0's "conveying" as contested questions. When a copyleft-trigger analysis turns on one, Claude is to flag it for attorney review and set out the factors cutting both ways.

**The memo.** Counsel receives a memo in this order: work-product header, bottom line, top-of-memo flags, per-package blocks grouped by severity, jurisdiction note, outbound check, and approval routing. The outbound check is included only if applicable, which it is here.